**Q: Which `auth.claude.com` calls need my HTTP wrapper to attach the JWT client credentials?**

Three of them. In Claude Platform OAuth (beta), JWT client authentication (RFC 7523) applies at these endpoints:

- pushed authorization request (PAR): `https://auth.claude.com/v1/oauth/par`
- token: `https://auth.claude.com/v1/oauth/token`
- revocation: `https://auth.claude.com/v1/oauth/revoke`

Every `POST` to them carries `client_id`, `client_assertion_type` set to `urn:ietf:params:oauth:client-assertion-type:jwt-bearer`, and `client_assertion`, a short-lived JWT signed by your identity provider. Put them in the body, as JSON or form-encoded with a matching `Content-Type`. Don't send an HTTP Basic `Authorization` header, since it isn't read for credentials and the PAR endpoint can refuse the request. A confidential client can send `client_secret` in the body in place of the two assertion parameters.